# Briefing for team leads: who owns what in a shared agent

**Subject:** the ownership model in Anthropic's single-agent-loop-kit, a reference implementation (not maintained and not accepting contributions) for replacing specialist subagents with one agent loop that loads skills and tools on demand.

**Where to start.** The kit ships a template, `templates/CONTRIBUTING-skills.md`. Its upkeep step says to copy that file into the repo and adapt it.

**The central team.** One small team owns three things: the system prompt, the shared end-to-end eval, and the review of anything new.

**The domain teams.** Each domain team owns its skills and tools, names a person responsible for them, and ships an eval with every skill.

**The gate.** Nothing new ships without a run of the shared eval. A skill arrives with an eval of its own, and the shared run is required as well.

**Writing and checking skills.** For skill work, the upkeep step points to `/skill-creator`. The command drafts new skills, and it audits existing ones for descriptions that are vague or that overlap.

**A test to keep.** Step 3 of the kit produces a with-and-without test for each skill, which compares results when the skill is present and when it is absent. The upkeep step asks that this test be kept for every skill and rerun at every model upgrade. Skills that the model no longer needs are then retired.